Before a React Native app joins or starts an embedded Zoom meeting, it goes through two earlier stages, init and then auth. After the join or start comes the in-meeting stage, and cleanup closes the sequence. Written out, the order is init -> auth -> join/start -> in-meeting -> cleanup. This is the lifecycle given by `zoom-meeting-sdk-react-native`, the React Native Meeting SDK skill of the partner-built Zoom plugin for Claude in anthropics/knowledge-work-plugins.